Notion's customers started building their own Claude integrations after a demo showing agents working on a kanban board went viral. They rigged together webhooks and custom servers to get Claude running inside Notion. In Anthropic's case study, Notion Product Manager Eric Liu said: "We saw that customers were willing to jump through hoops to have a native experience of agents within Notion, and Claude was the one people wanted most."